**Troubleshooting Claude Managed Agents event streams**

*Symptom: the stream ended, nothing was thrown, and the session's work isn't finished.*
The server is able to close a quiet stream without reporting an error, so a loop that finishes normally is not evidence of completion. The two legitimate exits are a `session.status_terminated` event and a `session.status_idle` event whose `stop_reason.type` is not `'requires_action'`. If the stream throws, or runs out before either has been seen, run the reconnect sequence again: open the stream, read the history, and dedupe by event ID.

*Symptom: after reconnecting, some events are missing and no error points to them.*
The stream is server-sent events (SSE), which doesn't replay. A fresh connection begins at "now", so whatever the session emitted while you were disconnected never reaches a client that only reopens the stream. In TypeScript, open `client.beta.sessions.events.stream(session.id)`, then read `client.beta.sessions.events.list(session.id)` before consuming live events.

*Symptom: tools run a second time after a reconnect.*
The history includes tool calls that were dealt with earlier. Leave a call alone if it already has a result, or if your client's own record says that it started the call. Answer the calls that remain.

*Symptom: a `user.interrupt` was sent and never showed up on the stream.*
Check whether the session was paused at its budget when you sent it. In that state the interrupt is accepted, ignored, and never emitted as an event.